Mei, Primary Owner of a marketing agency's Claude Team plan, hears that a campaign-brief tool isn't reaching the right people, and she can't remember whether it is a skill or a plugin. She opens the Inventory tab in Organization settings > Plugins & skills and searches by name. Filters could narrow the list as well: Source (Your organization, Organization library, or a specific marketplace), Audience (who can use the item), and Type (skills or plugins). Skills that the organization manages appear under Organization library. Once she finds the item, the menu button at the end of its row lets her view details and files, see version history, and change default and group access. For items that users created, the tab shows metadata and sharing status but not the files.